**`/status` doesn't name your managed source**

`/status` on Claude Code v2.1.242 or later has lines for the managed source it selected and for sources it skipped. If none of its lines names a source you deployed, inspect that source directly. For a managed settings file or MDM policy, confirm that it sits at the location for the operating system, such as `/etc/claude-code/managed-settings.json` for the file on Linux and WSL, and that it contains a policy key. For server-managed settings, run `claude doctor` in a shell on the developer's machine to see the fetch outcome; that check needs v2.1.248 or later.